A museum archivist receives a machine-written set of instructions for describing old photographs. Inside it are sample entries that she never supplied, laid out as paragraphs, while her catalog uses short one-line records. She wonders why the samples are there and whether she may change them.

This is an expected feature of the prompt generator in the Anthropic Console, which Anthropic announced on May 20, 2024. The generator has Claude write a prompt template from a task description, and in some cases Claude includes example inputs and outputs. Their purpose is to give clear direction about the types of answers Claude thinks the user wants. They appear only sometimes, so not every template has them.

Users can edit these examples to match their desired output formatting. The archivist can rewrite each sample output as a one-line record so that the examples show her catalog's layout.